# Worked example: a placeholder memory on Claude Platform on AWS, traced later

A team uses a memory store, the beta feature that keeps text documents (memories) at paths, through Claude Platform on AWS. They want a blank notes file now, and they want to see later when it changed and who changed it.

**Creating it.** An empty string as `content` gives an empty memory. The request is signed with SigV4 and carries the session token and workspace ID as headers.

```bash
curl https://aws-external-anthropic.$AWS_REGION.api.aws/v1/memory_stores/$MEMORY_STORE_ID/memories \
    -H 'Content-Type: application/json' \
    -H 'anthropic-version: 2026-10-21' \
    -H 'anthropic-beta: agent-memory-2026-07-22' \
    --aws-sigv4 "aws:amz:$AWS_REGION:aws-external-anthropic" \
    --user "$AWS_ACCESS_KEY_ID:$AWS_SECRET_ACCESS_KEY" \
    -H "x-amz-security-token: $AWS_SESSION_TOKEN" \
    -H "anthropic-workspace-id: $ANTHROPIC_AWS_WORKSPACE_ID" \
    -d '{
          "content": "",
          "path": "/projects/foo/notes.md"
        }'
```

**Saving the handle.** From the response, the team keeps the `id`, which starts with `mem_`. If the document later moves to another path, that ID still refers to it, and it is what a retrieve call needs.

**Answering "when?"** Weeks later they retrieve the memory by ID. The `created_at` field shows the creation time, and `updated_at` shows the most recent change. Both timestamps follow RFC 3339.

**Answering "who?"** The retrieved memory includes `memory_version_id`, a `memver_...` ID that points to the version containing the present text. The `created_by` field on that version tells them who made the last change. They rely on the pointer because no flag on a memory version marks it as the newest.